**Q: Oops, I submitted a Claude Message Batch with the wrong prompts. Can I still stop it, and will everything halt the moment I do?**

A Message Batch may be canceled any time before processing ends. Send this request with the batch's ID in the path:

```
POST /v1/messages/batches/{message_batch_id}/cancel
```

The halt is not necessarily immediate. Once cancellation is initiated, the batch enters a `canceling` state. During that state the system may complete any in-progress, non-interruptible requests before it finalizes the cancellation, so some of the requests with the wrong prompts may still finish after you cancel.